Megan Singh prepares a monthly vendor reliability report for her operations director. For a long time she copied figures based on reported outages from the Claude status page, and when she heard the measurement had changed, she worried the old series would vanish and her spreadsheet would lose its continuity.

It did not vanish. On December 11, 2026, Anthropic switched the Claude status page to request-based uptime, calculated from the share of requests that succeed. Incident-based uptime, the older figure derived from posted incidents, is still available on the page. The daily ranges and the monthly numbers can also be downloaded. Megan can keep reading the incident-based figure for her existing column and download the monthly numbers for her report.